Step 3.3 of datapack-builder, a skill in the investment-banking plugin of Anthropic's financial-services repository, governs formulas in the Excel data pack. All subtotals and totals must be formula-based, and calculated values are not to be hardcoded. The balance sheet is linked to the income statement where appropriate, and the cash flow is linked to both the income statement and the balance sheet. Cross-tab references are created for validation.